A slide deck may exist to reach a decision, to form consensus, to celebrate, to resolve a disagreement or to open a discussion, and its content should build toward whichever aim applies. Length shapes it as well: an introduction and conclusion might be unnecessary when there are few slides, while topic dividers might be needed when there are many. Both pieces of advice are given to Claude by the pptx skill, the folder of presentation-making instructions in Anthropic's anthropics/skills GitHub repository.